**Where do I find my design systems in Claude after moving them from the old Claude Design site, and where is the org default set?**

Moved design systems show up in the design system menu whenever you make a design or slide deck in Claude. For the full list, go to the Artifacts page (named Library on some accounts), open the Claude Design menu, and choose "View design systems." Clicking a name opens that design system. Owners set the organization's default from this same list by opening a design system's menu and choosing "Set as default."